**Q: Claude Desktop 3P + LiteLLM gateway. Want a fixed set of models in the picker instead of whatever gets auto-discovered. How?**

Set `inferenceModels`. In Claude Desktop on third-party (3P) with an LLM gateway, that key swaps model discovery, where the app reads the gateway's `GET /v1/models` response, for an explicit list that you write. Each entry needs the model ID in the form your gateway expects, including any routing prefix. With a LiteLLM-style prefix, an ID looks like `bedrock/us.anthropic.claude-opus-5`. One exception applies: a bare tier alias such as `sonnet` needs discovery to resolve, so including one leaves discovery running.